Beta features on Claude Models on Google Cloud (Anthropic managed) aren't all open to everyone, as some are limited to selected organizations. Account setup creates a new Anthropic organization for your Google Cloud project, separate from any that your company already has. To use a restricted beta feature, that new organization needs access of its own.